**Q: How do I keep a command from Claude's bash tool from eating all the memory or filling the disk?**

Set resource limits on the shell process. With the Claude API bash tool, commands run in a bash session that your application starts and owns, so capping what that process can consume is your responsibility. Cover CPU, memory, and disk; `ulimit` is one way to apply such limits.

These caps are an extra control on top of isolation. Run the session in a container or virtual machine as the least-privileged user that can do the work, and add the limits there. Give each command a deadline as well, to handle the ones that hang.